# Field notes: Macs and Claude Desktop v5.11492.0

Three changes in Claude Desktop v5.11492.0 (2026-11-12) are worth knowing for anyone who supports Macs, whether a Mac runs the app or serves as an SSH host.

**An update is waiting to restart.** A locked keychain may be the reason. The release made automatic restarts for updates on macOS hold off while the keychain is locked, with a ceiling of 72 hours. The wait doesn't extend to every restart: one timed by `autoUpdaterEnforcementHours` or `installedUpdateEnforcementHours` goes ahead regardless of the keychain.

**An external drive needs to come out while Claude is open.** Cowork on macOS gained better handling of this case. Shortly after a command on the drive finishes, Claude tries to release it, so the user can eject the drive without closing the app. The release is an attempt, and it comes a short time after the command ends.

**A Mac is the SSH host for Code sessions.** When the session uses the built-in SSH library, MCP servers from `claude_desktop_config.json` were changed to run on the host under Claude Code, as they do over OpenSSH. That covers configurations with the beta setting `sshTransport` set to `builtin`, and it applies to Linux hosts as well as Macs. The servers follow the MCP rules of the host, and they stop along with the session.